**Who writes what in your EFS bucket**

Among the Transcript and review files in your bucket, one group comes from your own team: its responses. Anthropic's roles have no ability to create, alter, or remove those. The rest comes from Anthropic, which puts Safety Case files under `review-cases/`, `review-summaries/`, and `review-notices/`, and Transcripts under `transcripts/`. On Claude Platform, with customer-owned storage in the Enterprise Frontier Safeguards (EFS) beta, the prefix for your team's responses is `review-responses/`.